**Q: I'm adding a lint rule to our request builder. Which `thinking` and `tool_choice` values should it block when the model is `claude-fable-5-2`?**

Block these four Messages API settings, each of which gets a 400 error on Claude Fable 5.2:

* `thinking: {"type": "enabled"}` with `budget_tokens`
* `thinking: {"type": "disabled"}`
* `tool_choice: {"type": "any"}`
* `tool_choice: {"type": "tool", "name": "..."}`

The two `thinking` forms fail because adaptive thinking is always on. The two `tool_choice` forms return a 400 `invalid_request_error` because forced tool use isn't supported. Let the rule pass an omitted `thinking`, `thinking: {"type": "adaptive"}`, and `tool_choice: {"type": "auto"}`, and point anyone adjusting thinking depth to the effort parameter.